**I heard Claude's desktop app now runs on any Linux distro. Correct?**

That overstates it. Claude Desktop for Linux is in beta, and it supports two distributions: Ubuntu and Debian. Both x64 and arm64 architectures are covered, so a Debian or Ubuntu machine with either kind of processor qualifies. Anthropic says support for additional distributions is coming in the future. Until then, Ubuntu and Debian are the supported choices. On those systems the beta offers Claude Code, Claude Cowork, and Chat at launch. For system requirements and setup guides, Anthropic points users to its Help Center.